**Q: I assumed `code-architect` was the feature-dev agent that checks finished code against project standards. Is that its job?**

No, that describes `code-reviewer`. In Anthropic's Feature Development Plugin, `code-architect` designs feature architectures and implementation blueprints. Its focus areas are codebase pattern analysis, architecture decisions, component design, the implementation roadmap, and data flow and build sequence.

The `/feature-dev` workflow triggers it automatically in Phase 4, Architecture Design, which comes before the feature is implemented in Phase 5. It can also be invoked manually for architecture design, for example with "Launch code-architect to design the caching layer".